A marketing coordinator at a furniture company keeps getting unfocused product copy from Claude. Her prompts open with two sentences about the spring catalog and her deadline, and the actual request appears somewhere near the bottom. She has been adding more background to fix this, with little change.

The place to look is the very first line. In a prompt to Claude, the first line is the most important part of the entire request, because it sets the stage for everything that follows. Getting it right can dramatically improve the results.

She should move the task to the top and state it plainly, for example: "Write a product description for our oak dining table." The details about the catalog can follow once Claude knows from line one what it is being asked to do.